**`available` and `active`: bucket statuses in the Admin API**

`available` and `active` are two statuses that a customer-owned Amazon S3 bucket can have in the Admin API under Enterprise Frontier Safeguards (EFS, in beta). `available` follows an activate request in which every check passed, and it means that the bucket is ready to attach. `active` follows a successful request that attaches the bucket to a workspace. An attach doesn't take effect right away, and `active` doesn't tell you that it has. Reading the workspace back through the API doesn't tell you either.